**Q: In the Zoom plugin's Team Chat bot webhook example, the meeting-started alert is just a line of text, isn't it?**

Not quite, because it carries a button as well. In the Zoom plugin's "AI-Powered Team Chat Bot with LLM Integration" use case, a `meeting.started` event triggers this call:

```javascript
await sendChatbotMessage(channelJid, accountId, {
  body: [
    { type: 'message', text: `Meeting "${payload.object.topic}" has started!` },
    {
      type: 'actions',
      items: [
        { text: 'Join Now', value: `join_${payload.object.id}`, style: 'Primary' }
      ]
    }
  ]
});
```

The `body` holds two elements. The `message` element announces that the meeting named in `payload.object.topic` has started. The `actions` element contains one button, labeled "Join Now", in `Primary` style. That button's value is `join_${payload.object.id}`, built from the `id` in the webhook's payload.